Developers checking the standing of sampling in the Model Context Protocol (MCP) will meet it in two Final Standards Track Specification Enhancement Proposals (SEPs). Sampling with tools was proposed on 2025-09-30 in SEP-1577. Deprecating sampling together with roots and logging was proposed on 2026-04-14 in SEP-2577, "Deprecate Roots, Sampling, and Logging". The general policy for feature lifecycle and deprecation in the specification sits in a Final Process proposal from 2026-04-17, SEP-2596.